In a Claude Enterprise organization that has enabled HIPAA, using Claude in the Chrome browser stays switched off until an Owner decides otherwise. Turning it on has consequences: Anthropic's Business Associate Agreement (BAA) does not cover data sent to third parties this way, and the administrators who enable it must see that their workforce meets applicable legal obligations. The feature is Claude in Chrome, and its control is at Organization settings > Claude in Chrome.